**Why does `_request_id` throw `AttributeError` now that I've switched my Claude calls to streaming in Python? It worked before.**

In the Anthropic Python SDK, `_request_id`, the value taken from the `request-id` response header, has to be read on the top-level object that a method returns. Reading it on a message built from a stream raises `AttributeError`, and so does reading it on a nested object. With the streaming helper, get the ID from the stream inside the `with` block, using `request_id` with no leading underscore:

```python
from anthropic import Anthropic

client = Anthropic()

with client.messages.stream(
    max_tokens=1024,
    messages=[{"role": "user", "content": "Hello, Claude"}],
    model="claude-opus-5-6",
) as stream:
    print(stream.request_id)
```

For a non-streaming `client.messages.create()` call, `message._request_id` remains the property to read.